**Worked example: an isolated research skill in Claude Code**

A developer wants `/endpoint-audit` to survey a codebase in a separate context. The first draft:

```yaml
---
name: endpoint-audit
description: Audit API endpoints
context: fork
agent: Explore
---

Use these API conventions.
```

The line `context: fork` makes Claude Code start a new subagent, here the built-in Explore type chosen by `agent`, with the skill body as its prompt. This draft returns nothing useful, for two reasons.

First, it contains a guideline and no task. A forked skill needs explicit instructions, since the subagent otherwise has no actionable prompt.

Second, the conventions are out of reach. The developer described some in chat, but the subagent can't see conversation history. The rest are in CLAUDE.md, but the Explore and Plan agents start without CLAUDE.md and git status in order to keep their context small. All this subagent has is its own system prompt and the `SKILL.md` text. The revision supplies everything:

```yaml
---
name: endpoint-audit
description: Audit API endpoints
context: fork
agent: Explore
---

Convention: every route path uses lowercase plural nouns.

1. Find route definitions using Glob and Grep
2. List each route that breaks the convention
3. Summarize findings with specific file references
```

Invoked in an interactive terminal session, the audit runs in the background by default. The developer continues working, and the result shows up in the conversation on completion. In the VS Code extension's chat panel or the Desktop app, it can run either in the background or within the turn that invoked it.